After a gym owner agrees to pay for the Claude usage in a class-schedule copywriter, her browser has to return to the product. The developer considers letting each gym type in a return address on a settings screen.

Linked billing, in beta on the Claude API, handles the return differently. The address belongs to the developer's own product and is called the redirect URI: the place that receives the browser once a customer approves. It is entered when the app is registered, and the registration ties it to a client ID.

Someone with the Admin role opens the OAuth apps page of the Claude Console at `platform.claude.com/customers/oauth-apps`, clicks **Create**, and enters the app's name and the redirect URI. The address has to follow the redirect URI rules, so the developer checks the planned address against them before registering.